A production company that uses a film-shoot scheduling assistant no longer appears among Anthropic's qualifying companies, eight months after the vendor began serving it with no data retained. The vendor's account manager drafts an email announcing a downgrade.

The email can stay unsent. For zero data retention (ZDR) on Claude Platform, the moment that decides eligibility is when the platform first serves the end customer with ZDR. A customer who was eligible then remains eligible after coming off Anthropic's eligibility list, unless Anthropic tells the platform otherwise.

Claude Opus 5.6 has its own reference point. For that model, the end customer must be eligible when the platform first serves them with ZDR on or after February 1, 2027. If the vendor plans to serve this production company with ZDR on Claude Opus 5.6, eligibility at that first time is what counts.